Before approving a new tool, an IT manager at a food distributor has two questions from his colleagues. The finance lead asks what an AI assistant could actually do with the company's Infor data, and the warehouse supervisor asks whose access rights it would use.

The listing for the Infor plugin on the Claude marketplace addresses both. It says the plugin unlocks Claude for Infor apps with Velocity Suite. On scope, the listing names four areas: orders, inventory, production and finance. In these, it says, users can get live answers and can also take action. On access, the listing states that all of this happens "within your own Infor permissions," meaning the permissions of the person using Claude. By that description, the finance lead would work under her own Infor permissions and the supervisor under his.